Members of a Claude API organization who can manage encryption keys usually hear by email when a customer-managed encryption key fails, and again when it recovers. Anyone using that message to judge the reach of a failure should know its limit: it names workspaces recently refused by the key management service (KMS), but possibly not every one. These emails are Anthropic's usual companion to the beta organization webhook events `external_key.failed` and `external_key.recovered`.